A downloaded template, a file from a vendor, a document with several collaborators, or imported data can each carry text meant to trick Claude. The risk has been observed in testing: when allowed to act without verification, Claude for PowerPoint could in some scenarios be manipulated into pulling out sensitive information, changing critical data, or acting destructively. The name for such planted text is a prompt injection.